Authentication differs between the cloud platforms that can create an external key config: Claude Platform on AWS signs with SigV4, while Google Cloud (Anthropic managed) uses a Google access token. Two lines of the curl command for the beta Create External Key endpoint stay identical on both:

```bash
-H 'Content-Type: application/json' \
-H 'anthropic-version: 2026-10-21'
```

One marks the payload as `application/json` and the other gives the version `2026-10-21`. Their names are `Content-Type` and `anthropic-version`.